**Q: Say I tell Claude to apply for leave in Darwinbox and it gets a detail wrong. Will it just file the request without asking me?**

It asks first. Write actions in Darwinbox's MCP server use what its Claude marketplace listing calls a "review-then-submit flow." Claude shows you the details of the action and asks for your confirmation before anything is filed in Darwinbox. In your leave example, you would see the request laid out and could spot the mistake before confirming. The listing describes this flow for write actions generally, so it isn't limited to leave requests.